The prototype works on a laptop: Claude Opus 5.6, called through the Claude API, opens parts suppliers' websites and reads stock levels for a bike-share operator. Then the operations team announces that production traffic goes through Amazon Bedrock.

The prototype uses the Python SDK's browser toolset, one of the browser and computer use SDK toolsets that connect Claude to a browser or desktop. Claude Opus 5.6 supports these toolsets in beta on the Claude API, Claude Platform on AWS, Claude Models on Google Cloud (Anthropic managed and Google managed) and Microsoft Foundry (hosted on Anthropic). It is not listed for Amazon Bedrock or for Microsoft Foundry (hosted on Azure).

The developer has two routes. Keeping Claude Opus 5.6 means deploying on a platform that lists it, such as Claude Platform on AWS. Staying on Bedrock means switching to a model listed there, such as Claude Opus 5.5.